Priya maintains the infrastructure for a travel-research assistant that runs as a Claude Managed Agents agent on Amazon Bedrock. She wants to know whether links from some built-in tool's results are kept out of the pages that the agent may fetch.

The Anthropic Terraform provider, in public beta, answers this through its `anthropic_beta_bedrock_agent` data source. Under `tools.agent_toolset_20260401.configs.web_fetch.url_sources`, the `server_tool_results` attribute states which of the `web_search` and `web_fetch` tools' results contribute URLs that may be fetched. Its read-only `except` block holds a `tools` list, and each tool named there is one whose results do not contribute.

That list has between 1 and 128 entries, and no two share a name. An empty list is rejected, so a configuration that leaves out no tool's results uses "all" instead.

```hcl
data "anthropic_beta_bedrock_agent" "travel" {
  agent_id = var.agent_id
}
```